An event-planning firm wants Claude spend split by event, and an admin has created a label named **Event budget line** in claude.ai. The developer needs to know what to type in the request and what else has to be ready.

The label is a project tag, and Usage and Cost Analytics API reports refer to it by its tag key. Take the name from the tags page (claude.ai/admin-settings/tags, under **Organization settings**), make it lowercase and replace each space with an underscore. **Cost code** becomes `cost_code`, and this label becomes `event_budget_line`.

Two more things are required on the tag side. The firm needs access to project tags, and the tag has to be set on its projects, either in claude.ai or through the Admin API. An Analytics API key with the `read:analytics` scope is also needed. These reports are in beta (header `analytics-usage-cost-2026-08-24`) and only for Claude Enterprise organizations.